**I put each case's difficulty level in `meta` and can't find it anywhere in the report. Did it get dropped?**

It's still in the data, but `meta` is carried through and never rendered. On a `results.jsonl` row in a `/claude-api build-eval` eval, anything you want to see belongs in `tags`. The test is whether the information matters for reading the result. Difficulty does, and so do short labels like source, user segment or language. Provenance IDs and raw annotator notes are sidecar data and stay in `meta`.

```json
{
  "tags": ["refunds", "hard"],
  "meta": {"provenance_id": "batch-7-row-112"}
}
```

With that change, "hard" shows as a chip beside the prompt, while "refunds", being `tags[0]`, is the table's section header.